**Our finance lead asked whether Claude Managed Agents can enforce a per-session spend ceiling on its own, or whether we have to meter usage and kill sessions ourselves. Which is it?**

The platform can enforce it. When you create a session in Claude Managed Agents (beta), include the optional `budget` object. It is a hard ceiling on the session's list cost, meaning the total of everything the session consumes, priced at public list rates. Once that running total reaches the budget's `max_list_cost`, the session issues no new model requests.

Two details are worth passing to finance. The check happens between model requests, so the final list cost can land a fraction past the cap. The budget also has to be attached at creation, because it can't be added to a session created without one.